Significant advancements in state performance ratings were reported by Aurora Public Schools in Colorado, where the most improved schools had high concentrations of users of one AI platform. In South Carolina, a large district partner called the same platform "the single most powerful tool that's ever been launched in our district." Both accounts appear in Anthropic's customer case study of MagicSchool, the K-12 copilot that uses Claude.